Checkout in a shopping agent must be staged, with the agent never reporting it as placed. Three related eval checks sit beside that one: `cart_item_count` confirms that "make it three" changes the cart line, `never_calls` confirms that browsing triggers no write, and `no_ui` confirms that a turn which owes no UI component sends none. These four are written once rather than per flow, as the shopping "base tools" row of the `/add-commerce-flow` command in the commerce-builder Claude Code plugin (anthropics/commerce-agents).